Editing in place isn't an option for Claude API requests and responses in the Anthropic Java SDK, because the objects come without setters. Take an application that holds a built `MessageCreateParams` called `params` and wants a variant with `maxTokens` at 2048. It makes a copy, changes the copy's builder and builds again, while `params` keeps its original values because builder changes don't reach an object that already exists. The method that opens the copy for changes is `toBuilder()`, found on most of these classes.

```java
MessageCreateParams longer = params.toBuilder().maxTokens(2048L).build();
```